Among all the write and delete scopes for Enterprise Admin API keys, `write:ip_allowlist` stands alone in including read access. A key that holds it can view the organization's IP allowlist as well as replace it, with no need to add `read:ip_allowlist`. Other write scopes, such as `write:plugins`, leave read endpoints to their matching read scope. The IP allowlist endpoints are in beta.